The dashboard for a fleet of delivery vans feels slow. When Claude asks for the locations of five vehicles in one reply, the backend fetches them one after another, because the developer believes the listed order is mandatory.

For custom tools like these it isn't. With parallel tool use, one assistant turn can contain several `tool_use` blocks, each a request to run a tool, and the Claude API doesn't prescribe an execution order for them. The application decides. It can run the calls concurrently, using `Promise.all` or `asyncio.gather`. It can run them sequentially in the order they appear. It can also mix the two in any combination that suits the tools.

The fleet backend can therefore start all five location lookups at once and return the five `tool_result` blocks together in the next user message. The computer use tool and browser use tool are stricter: their batched calls run in order.